An orchestra's staff already ask Claude about rehearsal schedules, and the librarian now wants the same for sheet-music inventory. The developer assumes that a second internal server means standing up a second connection from scratch.

The Claude Enterprise MCP (Model Context Protocol) tunnel that's already running can serve both. Two people do the work. The developer adds a route, a line mapping a name to the server's internal URL, to the tunnel stack. Then an Owner or Primary Owner adds a custom connector for the server in claude.ai. If the inventory server had been routed earlier, only the connector would be missing.

Route count has a floor and a ceiling. The tunnel stack needs at least one route. Above 100 routes, the tunnel client can't connect and none of its routes work, so the rehearsal server would stop working along with the new one.